`jobtitle`, `hs_buying_role`, `num_associated_deals` and `hs_is_unworked` are HubSpot fields that the lead-triage skill in Anthropic's small-business plugin pulls for tie-breaking. `jobtitle` and `hs_buying_role` serve as authority tie-breaks. `num_associated_deals` shows whether deals are attached, and a lead with pipeline attached outranks one without. `hs_is_unworked` set to `true` means that nobody has touched the lead yet.